**Worked example: a Kubernetes worker calls Claude Opus 5.6 without an API key**

A Python worker on Kubernetes calls the Claude API directly through Workload Identity Federation (WIF), which swaps an identity provider's JWT for a short-lived Anthropic token.

**The identity token.** Kubernetes supplies the JWT as a projected service-account token, here at `/var/run/secrets/anthropic.com/token`. Its `iss` claim identifies the provider, and `sub` with the other claims identifies this worker. Elsewhere the equivalent JWT comes from the Google Cloud metadata server, the Azure Instance Metadata Service (IMDS) or the GitHub Actions OIDC endpoint.

**The Console setup.** An admin runs the Claude Console's Connect workload wizard and keeps its prefilled values, `oauth_scope=workspace:developer` and `token_lifetime_seconds=600`. Both can be changed. The 600 comes from the wizard; an API request that leaves out `token_lifetime_seconds` gets 3,600 seconds.

**The IDs.** The admin records the federation rule ID (`fdrl_...`), for the rule that matches the worker's JWT, and the service account ID (`svac_...`), for the identity the worker acts as. Every exchange request passes both, together with the organization ID. This rule covers more than one workspace, so the workspace ID goes along too.

**The client.** The Anthropic Python SDK accepts all of it explicitly:

```python
from anthropic import Anthropic, WorkloadIdentityCredentials, IdentityTokenFile

client = Anthropic(
    credentials=WorkloadIdentityCredentials(
        identity_token_provider=IdentityTokenFile(
            "/var/run/secrets/anthropic.com/token"
        ),
        federation_rule_id="fdrl_...",
        organization_id="00000000-0000-0000-0000-000000000000",
        service_account_id="svac_...",
        workspace_id="wrkspc_...",
    ),
)

message = client.messages.create(
    model="claude-opus-5-6",
    max_tokens=1024,
    messages=[{"role": "user", "content": "Hello, Claude"}],
)
print(next(block.text for block in message.content if block.type == "text"))
```

Only the constructor is specific to federation; the `client.messages.create` call is written as usual.